freee-api-skill, part of the freee plugin for Claude, provides detailed API references and usage guides across many freee areas. Its description names accounting, HR and labor, invoicing, man-hour management, sales, IT management, fixed assets, receivables management and accounts. The list continues with outsourcing (contractor) management, surveys, business opening, personnel evaluation, employee master, tax filing and Sign, which the description identifies as electronic contracts.